**Q: Is the Bedrock Mantle client called the same thing in every Anthropic SDK? I searched the C# package for `AnthropicBedrockMantle` and came up short.**

The name changes by language. `AnthropicBedrockMantle` is the Python and TypeScript spelling; in C# you want `AnthropicBedrockMantleClient`. These are the entry points that can sign requests with AWS SigV4 for Claude in Amazon Bedrock on the `bedrock-mantle` endpoint:

| Language | Entry point |
| --- | --- |
| C# | `AnthropicBedrockMantleClient` |
| Go | `bedrock.NewMantleClient()` |
| Java | `BedrockMantleBackend` |
| PHP | `MantleClient` |
| Ruby | `Anthropic::BedrockMantleClient` |
| Rust | `bedrock_mantle::Client` |

In C#, after `dotnet add package Anthropic.Bedrock`:

```csharp
using Anthropic.Bedrock;

var client = new AnthropicBedrockMantleClient(new() { AwsRegion = "us-east-1" });
```

The SDK's standard client can't replace these for SigV4, since it reaches Bedrock with bearer tokens only.